Whether to write your own preview bookkeeping for Claude Managed Agents event deltas (beta) depends on how much control the application needs. With custom requirements, in whatever language, hold the text in a temporary map keyed by `(event_id, index)`, work with the generated event types, and reconcile against the buffered event on every model request. That is the manual pattern. Otherwise the `index` tracking (`Index` in C# and Go) can be handed to the accumulator helper, which comes with each SDK that supports event deltas.